Shoppers using a furniture store's chat assistant normally see a line such as "Let me check stock" before a lookup. After the store changes Claude models, the line no longer shows in the chat window.

A likely cause is the block type. In the Claude API, a remark that Claude makes ahead of a tool call arrives as a `text` block or, on some models, as a progress update inside a `thinking` block. A chat window that renders only `text` blocks misses the second form.

The developer should inspect the response content before the `tool_use` block and handle both places. A `thinking` block in that position may be carrying the remark. Whichever form it takes, the assistant message goes back whole with the tool result, with its `thinking` and `redacted_thinking` blocks in their original order.